**The `strict` parameter for function calling in the OpenAI SDK compatibility layer**

The `strict` parameter for function calling has no effect in the Claude API's OpenAI SDK compatibility layer, which lets official OpenAI SDKs call Claude models. The layer ignores it. As a result, the tool use JSON returned for a function call carries no guarantee of following the schema that the developer supplied. Applications that need the schema enforced should use structured outputs on the native Claude API.